A data journalist suspects that his skill leans heavily on shell commands instead of reading files directly. He would like counts from an actual run.

The skill-creator plugin in Anthropic's anthropics/claude-plugins-official repository records them in `metrics.json`, the output of the executor agent. The file is located at `<run-dir>/outputs/metrics.json`, inside the run's `outputs` folder. Its `tool_calls` field gives a count per tool type, such as Read, Write, Bash, Edit, Glob and Grep, and `total_tool_calls` is the sum of all tool calls. In the schema's sample, the six counts add up to 18:

```json
"tool_calls": {
  "Read": 5,
  "Write": 2,
  "Bash": 8,
  "Edit": 1,
  "Glob": 2,
  "Grep": 0
},
"total_tool_calls": 18
```

Setting the `Bash` count against `total_tool_calls` tells the journalist what share of the calls went to that tool.